A coffee roaster's wholesale team wants Claude to check bean stock on an internal server. During installation, the identity token is swapped for access without complaint, but the next API call is refused with `403`.

This pattern points to permissions in MCP tunnels on Claude Platform, which are in research preview. The setup component, run as a Helm Job or as the Compose `setup` service, authenticates to the Tunnels API by exchanging an OIDC JWT through your federation rule. A successful exchange followed by `403` has two possible causes:

- The rule's scope doesn't include `workspace:manage_tunnels`.
- The rule's service account isn't a member of the workspace the tunnel belongs to.

Set the scope on the rule and add the service account to the tunnel's workspace. On Helm, delete the failed `mcp-tunnel-setup` Job before retrying, because Helm doesn't manage hook resources.